Enriching leads consumes Apollo credits, and the user is told how many before it happens. Once the candidate preview table is shown, Claude is to put this question to the user and hold off until it is confirmed: "Add these [N] contacts to [Sequence Name]? This will consume [N] Apollo credits for enrichment." The instruction appears in step four of `sequence-load`, the partner-built Apollo plugin's skill for bulk-adding leads to an Apollo.io outreach sequence.